Anders, an architect who scripts his own tooling, keeps a spreadsheet of past Claude conversations and pastes in an identifier and a short title after each one. He often forgets, so the sheet has gaps.

The Python Agent SDK can produce that list for him. `list_sessions()` lists past sessions with their metadata and returns `list[SDKSessionInfo]`, where each item includes properties such as `session_id` and `summary`, the display title. The function is synchronous and returns immediately, so he needs no `await` or event loop.

```python
from claude_agent_sdk import list_sessions

# One project only
for session in list_sessions(directory="/path/to/project"):
    print(f"{session.summary} ({session.session_id})")

# Every project
all_sessions = list_sessions()
```

Passing `directory` narrows the results to that project directory. Leaving it out returns sessions across all projects, which suits the days when he can't recall where a conversation took place.